When a POST reaches a Model Context Protocol (MCP) Streamable HTTP server (revision 2026-07-28) with no version header, the outcome depends on whether that server supports clients older than `2025-06-18`. If it does, it is permitted, though not obliged, to assume version `2025-03-26`. If it does not, rejecting the request is mandatory. The allowance exists because protocol versions before `2025-06-18` had no definition for the header in question, `MCP-Protocol-Version`.